Elena, a freelance developer, is adding file editing to a client's legal-template assistant. She copied a long example from a coworker and cannot tell which lines are mandatory and which she may delete.

The example defines Claude's text editor tool for the beta Messages API. For versions `text_editor_20250124` and `text_editor_20250429`, only `type` and `name` are required. Five more fields are accepted, all optional: `allowed_callers`, `cache_control`, `defer_loading` (a boolean), `input_examples` (an array of maps) and `strict` (a boolean). The smallest JSON definition for the January 2025 version is therefore:

```json
{"type": "text_editor_20250124", "name": "str_replace_editor"}
```

A definition for the April 2025 version that also sets two of the optional booleans reads:

```json
{
  "type": "text_editor_20250429",
  "name": "str_replace_based_edit_tool",
  "defer_loading": false,
  "strict": true
}
```

Both versions share the same optional fields, but each requires its own `name` value.